# Decision guide: how developers authenticate Claude Code to your LLM gateway

An LLM gateway forwards Claude Code requests to your model provider, and each developer needs a way to authenticate to it. Your choice determines what you send out and what developers see at first launch.

**You have no managed-settings distribution.** Hand the values to each developer to set themselves: the gateway URL, a personal credential, the variable for it, and any conditional variables with their values. The variable depends on the gateway:

| Gateway type | Variable |
| :- | :- |
| Bearer token | `ANTHROPIC_AUTH_TOKEN` |
| `x-api-key` header | `ANTHROPIC_API_KEY` |

**You can push a managed settings file.** Distribute the address along with an `apiKeyHelper`, a command that gives each machine its own key:

```json
{
  "env": {
    "ANTHROPIC_BASE_URL": "https://llm-gateway.example.com"
  },
  "apiKeyHelper": "/usr/local/bin/get-gateway-key"
}
```

In both cases, success looks the same: running `claude` opens a session and the login screen doesn't appear.

**You want developers to use company accounts.** This option needs Claude Code v2.1.347 or later, a gateway reached through `ANTHROPIC_BASE_URL` that accepts tokens from your identity provider, and `inferenceIdpOidc` deployed in a managed settings file or device-wide MDM policy. A sign-in screen is expected here. Developers meet **Sign in to your organization's gateway** in first-run setup or when they run `/login`. Tell them to press Enter on that screen and sign in with their company account. Inside a session, the message `You are not signed in to your organization's gateway` is resolved by running `/login`.